Before sending new Claude Desktop settings to a hotel group's front-office computers, Yusuf wants to try them on his own laptop. Later he will need a file for his device management tool, and he worries that producing it might overwrite what he has on his machine.

Two buttons in Claude Desktop's configuration window (**Developer → Configure Third-Party Inference…**, available once Developer Mode is enabled) handle these jobs separately.

**Apply Changes** is for testing. It writes the configuration to Yusuf's own Claude settings and relaunches the app, so he can see whether it works.

**Export** is for the fleet. Once the test succeeds, he clicks it and chooses a format for deployment. Exporting leaves his local settings untouched, so only **Apply Changes** alters his laptop.